A school district's timetable tool organizes its inputs by campus and term, and the developer wants an agent to see them in that same folder structure. Her plan is to have the agent create empty folders first and attach the files afterward.

No setup step is needed in Claude Managed Agents, a beta feature that uses the `managed-agents-2026-04-01` header. Each file resource can carry a `mount_path` that says where the file appears in the session's sandbox, and when that path is nested, its parent directories are created automatically. She passes this array as `resources` when creating the session in the Python SDK:

```python
resources = [
    {"type": "file", "file_id": "file_abc123", "mount_path": "/north/fall/rooms.csv"},
    {"type": "file", "file_id": "file_def456", "mount_path": "/south/fall/rooms.csv"},
]
```

Because paths are rooted under the uploads directory, the first file appears at `/mnt/session/uploads/north/fall/rooms.csv`, with `north` and `fall` made along the way.